The owner of a twelve-person bakery supplier had staff answering customer calls, doing invoices, and ordering stock. He wanted training that would help all of them, and himself, work with AI in practical ways.

Anthropic's AI Fluency for Small Business course is aimed at that mix of roles, and PayPal is a partner on it, as the PayPal case study on claude.com states. The course helps small business staff build practical collaboration skills, whether they work in customer interactions, back-office management, supply chain operations, or leadership. At the bakery supplier, the person on the phones falls under customer interactions, the bookkeeper under back-office management, the buyer under supply chain operations, and the owner under leadership.